Some Claude Enterprise chats report no tags for reasons unrelated to what a user set. One such case is an organization that is not eligible for the tags feature. Another is a chat the user deleted in claude.ai, which the Compliance API still lists with a populated `deleted_at`. For either kind of chat, List chats and Get chat messages give the empty object `{}` as the value of `tags`.